To confirm fallback credit in a Claude API response, read two fields of the retry's `usage` object. Fallback credit is the beta (header `fallback-credit-2026-07-01`) that reprices cached tokens when a refused request is retried on another model. It works by moving tokens from one field to the other: `cache_creation_input_tokens` is lower, and `cache_read_input_tokens` is higher by the same amount. Because the decrease and the increase match, the sum of the two fields is unaffected by the credit.